**I don't want to bother our Owner for nothing. Which MCP tunnel setup failures in Claude Enterprise really get fixed by a fresh setup token?**

Among the clear cases are these three. The first is `it has no credential` in the setup log. The second is a 401, once you've ruled out a forward proxy removing the `anthropic-beta` header; the 401 then means the setup token is no longer valid, or what you stored is a different credential, such as a connect token or a Developer API key. The third is a 404 with `Tunnel not found` when your tunnel ID matches the one on the tunnel's page in claude.ai, which means the setup token belongs to another tunnel. In each case, run setup with a new token.